**Q: My understanding is that `policy-monitor` in the ai-governance-legal plugin tracks newly published AI laws. Correct?**

That describes a different job. In the anthropics/claude-for-legal repository, `/ai-governance-legal:policy-monitor` looks for policy drift inside your own practice. It sweeps across saved AI impact assessments, use case triage results and vendor reviews to find where your written AI governance policy no longer matches what the team does, and it proposes updates. For comparing a new AI regulation with your posture, the plugin has a separate command, `/ai-governance-legal:reg-gap-analysis`, which shows the gaps a rule opens and the remediation it forces.